A latency target such as "p90 under 10 s" tells `/claude-api latency-optimize` what to measure on a Claude API workload. The workflow takes the metric and the percentile from the user's words, here the 90th percentile against a 10 second threshold. It then checks that the data includes enough tasks to show that percentile, starts from the changes that move it, and says plainly whether each result meets the target. Going further after a result meets it is the user's call.